# Questions and answers about the Microsoft 365 connector for Claude

**Which Microsoft services can people ask Claude about?**
Outlook, SharePoint, OneDrive, and Teams.

**Does Claude only read, or can it act too?**
That depends on the write tools, the connector's tools for changing content. When they are on, Claude can also send mail or update files for the connected person.

**Can we point it at just a few SharePoint sites?**
No. Administrators have no option to confine the connector to specific sites. SharePoint searches span the tenant, meaning your organization in Microsoft Entra, and run with the permissions of whoever is connected.

**Must an Owner be the one to add it?**
On Team plans, an Owner or Primary Owner adds the connector and limits its tools. Enterprise plans add a further possibility: a member with a custom role in which **Libraries** is set to **Can manage** can do both of those things as well.

**Our Global Administrator has a Claude account. How do they approve it?**
The Microsoft Entra Global Administrator goes to the Connectors directory (claude.ai/customize/connectors), picks **Microsoft 365**, and selects the connect button, labeled something like **Add** or **Connect**. If a choice of account type appears, the answer is **Work or school account**. After signing in with the administrator account and reviewing the listed permissions, they select the checkbox that consents on behalf of the organization, then accept.

**Will each employee see the same permission approval afterward?**
No. The administrator's account ends up connected, and other people in the tenant can connect without being asked to approve permissions.